`cowork_otlp_content_capture` lists the kinds of content that Cowork's OpenTelemetry export may include. The Compliance API returns it from `GET /v1/compliance/organizations/{organization_id}/settings`, with entries drawn from `assistantResponses`, `rawApiBodies`, `toolContent`, `toolDetails` and `userPrompts`. `assistantResponses` is always listed when `userPrompts` is. An empty list means none. Null means the organization has not saved a list, so each device's own configuration decides, or Cowork's default where a device has none.

```json
{
  "type": "cowork_otlp_content_capture",
  "name": "cowork_otlp_content_capture",
  "value": ["assistantResponses", "userPrompts"]
}
```